**Retrieve API Key in Anthropic's Admin API: what inputs does it take?**

There is one path parameter and one optional header. The path parameter is `api_key_id`, a string holding the ID of the API key you want information about. It fills the placeholder in the route:

```
GET /v1/organizations/api_keys/{api_key_id}
```

The header is `anthropic-version`, an optional string; the example request sets it to `2026-10-21`. Beyond those inputs, the call has to be authenticated, because this Admin API endpoint requires an Admin API key. The example request passes that key in an `Authorization: Bearer` header.